A hospital supply company's operations lead, Tomás, has three errands before a Monday meeting. He wants to see where the inventory table gets its data, pull the team's agreed figure for weekly orders, and start the job that refreshes everything. He would like to do all three in one conversation with Claude.

According to its Claude marketplace listing, the dbt plugin for Claude handles each one. It lets users browse dbt models, sources and lineage, which answers his question about where the inventory data comes from. It lets them query metrics from the dbt semantic layer, which covers the weekly orders figure. And it lets them trigger jobs on the dbt platform, which covers the refresh.

Tomás adds it from claude.com/marketplace/plugins/dbt with the "Add to Claude" button.